**Can I tell who sent a user message in a Bedrock thread?**

*A few of our services post into the same Managed Agents session on Amazon Bedrock. When I stream a thread, does a user message say where it came from?*

Look at `sent_by`. Here is Anthropic's example `user.message` event from the thread event stream in the Managed Agents beta:

```json
{
  "id": "sevt_011CZkZGPp1iBcp4kaQSihUm",
  "content": [
    {
      "text": "Summarize claim 2291.",
      "type": "text"
    }
  ],
  "sent_by": {
    "arn": "arn:aws:iam::111122223333:role/ExampleRole",
    "role_id": "AROAEXAMPLEID",
    "type": "role_actor"
  },
  "type": "user.message",
  "processed_at": "2026-03-15T10:00:00Z"
}
```

In this example the sender is an AWS IAM role, identified by `arn`, `role_id` and `type: "role_actor"`. The event also has an `id` beginning with `sevt_`, a `content` array holding a text block, and a `processed_at` timestamp.